Ben maintains an open-source library and has Claude read the same changelog site throughout the day in Claude Desktop's Code tab. He approves the site, Claude moves to another page, and the question comes back.

The option chosen on the Browser pane's site permission card decides how long approval lasts. A card shows up to two of these:

* **Allow once** approves the page Claude is on or opening in a tab, until the tab reloads or loads another page.
* **Allow for this session** approves the site in this session for up to 24 hours, ending sooner if you quit the app or archive the session.
* **Always allow** saves the approval for that site on your device, and you can revoke it in Settings.

Ben had been picking **Allow once**. When offered, **Allow for this session** suits a day's work, and **Always allow** suits a site he uses every week.